**The installation reference in the nextflow-development skill**

The nextflow-development skill belongs to Anthropic's bio-research plugin, which lives in the GitHub repository anthropics/knowledge-work-plugins. Among its files is an installation reference, `bio-research/skills/nextflow-development/references/installation.md`. That reference has six parts: a quick install of Nextflow, Docker setup, Singularity setup for HPC (high-performance computing) systems, the optional nf-core tools, a step to verify the installation, and fixes for common issues.